A grant-writing assistant for a nonprofit is being wired up in PHP by a volunteer who generated a personal API key scoped to the whole organization. He has seen a colleague mention "telling it which workspace" and isn't sure whether that step concerns him.

It does. With the Anthropic PHP SDK, a personal or service account key that is scoped to the organization needs a workspace named on the request. The workspace ID goes in the `anthropic-workspace-id` request header. The condition has two parts: the key is a personal or service account key, and its scope is the organization. The PHP SDK has a per-request option for this, described under "Select a workspace" on Anthropic's Developer API keys page.

API keys are not the only way to authenticate. The authentication options also include Workload Identity Federation, which Anthropic's Authentication guide covers.